**Threat walkthrough: following one compromised tool execution**

Suppose an agent built on Claude Managed Agents (beta) runs user-supplied scripts in a self-hosted sandbox, and one script turns out to be hostile. Four choices made by the operator decide how far it gets.

**What it can touch on disk.** Tools hold exactly the permissions of the process that runs them. A process user with broad rights and a generously mounted filesystem gives the script all of that. Least privilege for the process user, with only the directories the tools require mounted, shrinks the blast radius.

**What it can do in the runtime.** Nobody at Anthropic has inspected or verified the sandbox image, so any hardening is hardening you applied. Common measures are a read-only root filesystem, a non-root user, and removal of unnecessary Linux capabilities.

**Where it can connect.** Network access comes from your VPC and firewall rules. With no egress restrictions, the script can reach arbitrary external hosts. Allow outbound traffic to the endpoints your tools need and block the rest.

**Whose sessions are exposed.** The worker, the process that polls for work, authenticates with the environment service key, `ANTHROPIC_ENVIRONMENT_KEY`, whose scope is one environment's work queue. When all users share an environment, that key reaches every session in it. For untrusted code, consider a separate workspace and environment for each trust boundary, such as one per user, so that a key reaches only that boundary's sessions.

Cloud platforms differ on the last point, because the worker uses the platform's credentials instead of the key. On Claude Models on Google Cloud (Anthropic managed), the worker's IAM role applies to every workspace in the project, so each untrusted workload needs its own project.